**Enterprise IP allowlist and `bridge.claudeusercontent.com`**

When filling in the Claude Enterprise IP allowlist (beta), which limits covered apps to specific IP ranges, check how your proxy handles `bridge.claudeusercontent.com`. Four features connect through that host: Claude in Chrome, Cowork, Remote Tools, and work across apps in the Office add-ins. If the proxy sends it out through a different address from `claude.ai` and `api.anthropic.com`, add that address to the list as well.